A school district's IT technician is building a small tool that shows teachers a list of their Zoom chat channels, lets them pick one, and posts an announcement under their own name. He has reached the step where the app has to ask for permissions and doesn't know which ones to request.

These permissions are OAuth scopes. For Zoom's user-level Team Chat API, the team-chat skill in the partner-built Zoom plugin (in Anthropic's knowledge-work-plugins GitHub repository) lists two typical ones:

```
chat_message:write
chat_channel:read
```

The second, `chat_channel:read`, is for listing channels, which covers the picker in his tool. Getting the scopes right matters because Team Chat API calls require a user token with the right scopes, and the skill says "invalid access token" errors are almost always missing scopes or the wrong app type.